**Q: When one of Ramp's agents falls short, I'd assume the team locks it into a tighter script. Is that what happens?**

Ramp says it tries to go the other direction. Speaking with Boris Cherny of Anthropic in an Office Hours conversation, Ramp CTO Rahul Sengottuvelu said that when the model or the harness around it has a shortcoming, Ramp does its best to give the model more tools, more context and more agency. The aim is to be almost able to treat agents like a coworker, someone you can ask to go figure out an exception that keeps popping up or an issue a customer is complaining about. According to Sengottuvelu, wanting that simple goal is what lets Ramp work out which systems and what level of access the model needs.